A technical lead at a Korean legal startup is comparing language models and worries that many of them write fluent English but stiff or inaccurate Korean contracts and briefs. He asks how another company in the field made its choice.

Law&Company, which runs the AI legal assistant SuperLawyer, evaluated multiple AI models and selected Claude for its performance in Korean legal documentation and its technical capabilities, according to Anthropic's case study. CEO Bon-hwan Kim explained the decision this way: "Claude demonstrates exceptional capabilities in generating Korean legal documents. Its advanced knowledge and understanding of legal matters, combined with extensive training in Korean enables it to outperform other models in producing high-quality legal writing." That is Law&Company's own assessment from its evaluation, and it points the lead toward testing Korean legal writing quality directly.